An effective contract review prompt for Claude Cowork does three things. It compares the contract against the team's own baseline, so a green, yellow or red rating measures deviation from the team's playbook and not from a textbook. It asks for both the fix and the reasoning: paste-ready redline language plus a rationale that holds up with counsel. It also saves detail for the problems, giving standard clauses one line so that the depth goes where the risk is.